An approval rule in the system prompt of a Claude Opus 5.6 agent marks an action that needs approval even when the user says to go ahead. Write such a requirement out explicitly as a rule. The rule steers the model, but a prompt is not a guarantee. If the rule must hold every time, the application should enforce it as well.